**Worked example: sorting a competitive analysis into skill and MCP parts**

Anthropic's article "Extending Claude's capabilities with skills and MCP servers" (December 19, 2025) sketches a hypothetical technical competitive analysis skill. Such a skill might search Google Drive for internal research, pull competitor repos from GitHub, and gather market data via web search. The example shows that a single skill can coordinate multiple Model Context Protocol (MCP) servers at once. MCP is the protocol that links Claude to third-party tools.

**Step 1: State the rule.** Anthropic's guideline is that explaining how to do something calls for a skill, and needing Claude to access something calls for MCP.

**Step 2: Find the access needs.** Reaching Google Drive and reaching GitHub are both matters of access. Anthropic defines MCP as tool connectivity and considers it best for data access, API calls and external actions.

**Step 3: Find the method.** Coordinating the internal research, the repos and the market data into one analysis is a matter of procedure. Anthropic defines a skill as procedural knowledge that teaches Claude how to do something, best suited to workflows, standards and methodology.

**Step 4: Classify any additions the same way.** Anthropic says MCP extends what Claude can access and use. A team that also wanted real-time data, by searching Notion pages, reading Slack messages or querying databases, would be adding MCP connections. Actions in external systems belong on that side too, including creating GitHub issues, updating project management tools and sending notifications.